A site reliability engineer runs Claude Code through Vertex, and a colleague runs it through Foundry. On an earlier version, a response once stopped arriving partway and the session sat there with no end. He asks whether stalled responses get cut off, and whether the cutoff can be switched off.

Claude Code 2.1.169 restored a default idle timeout of 5 minutes on Vertex and Foundry. With it, a stalled stream aborts instead of hanging indefinitely. Because the timeout is a default, neither engineer has to configure anything to get it. Anyone who wants to opt out sets `API_FORCE_IDLE_TIMEOUT=0`:

```bash
API_FORCE_IDLE_TIMEOUT=0 claude
```

Opting out gives up the 5-minute abort that ends a stalled stream.